`workflow_run.status_idle` and `workflow_run.status_running` together trace a budget pause in Claude Managed Agents (beta), on sessions whose agent has dynamic workflows turned on. The idle event reports that a workflow run was paused at the session's budget, and the running event is sent again when the run resumes. Interrupts weaken both signals. A pause that follows an interrupt might not produce `workflow_run.status_idle`, and a resume that follows one might not produce `workflow_run.status_running`.